**When I fetch a group, how do its roles show up? I was hoping for role names I could print directly.**

They appear as IDs. In the example response of the Claude API's Get RBAC Group endpoint, the `role_ids` field is an array of RBAC role IDs, with the sample value starting with `rbac_role_`:

```json
"role_ids": [
  "rbac_role_016J8xVtKpDq3Wy9ZmN2hR4s"
]
```

The sample group lists one role, and the value is still wrapped in an array, so parse it as a list of strings. No role names appear in that example; its `name` field is the name of the group itself. The request is `GET /v1/organizations/rbac_groups/{rbac_group_id}`, and the RBAC Groups API is available only to Claude Enterprise organizations.